# How to route Claude Desktop on 3P Code sessions through a corporate launcher

A corporate launcher is the program that an organization uses to start Claude Code. Claude Desktop on 3P can start its Code sessions through that launcher on macOS and Linux devices, and on macOS and Linux hosts reached over SSH. Three kinds of session start without a launcher: those on a Windows device itself, those in WSL, and those on a Windows host over SSH.

**1. Switch the feature on.** In Claude Desktop's configuration, set `claudeCodeProcessWrapperEnabled` to `true`. Until you do, Claude Desktop starts Claude Code directly. When the device's managed profile sets `bootstrapUrl`, have the bootstrap server return `claudeCodeProcessWrapperEnabled` too, because a response without that key turns the launcher off.

**2. Name the launcher.** This happens in Claude Code's managed settings, not in Claude Desktop's configuration. Use either `processWrapper`, or `CLAUDE_CODE_PROCESS_WRAPPER` inside the `env` block.

**3. Put the name on the machine where the session runs.**

| Session runs on | Name the launcher in | These places don't work |
|---|---|---|
| A macOS or Linux device | That device's Claude Code managed settings | Server-managed settings, the user's own settings |
| A macOS or Linux host over SSH, from any device including Windows | The host's Claude Code `managed-settings.json` file or `managed-settings.d` folder | A configuration profile |

Take care with steps 2 and 3. New Claude Code managed settings can replace Claude Desktop's policy, and that includes the sandbox. Follow the procedure called "Add a key to Claude Code managed settings" when you add the launcher's name.